**Which hosts can I put in Token endpoint for a Tunnel OAuth configuration? Our token service runs on a different origin from our login page.**

The **Token endpoint** field for a Claude Enterprise MCP tunnel accepts two kinds of URL: one under `tunnel.anthropic.com`, or one on the same origin as the URL in **Authorization endpoint**. It rejects every other URL, so your token service's separate origin won't be accepted.

The tunnel option fits your layout. Route the authorization server through the tunnel, then work with an Owner to enter that route's tunnel hostname in **Token endpoint** and in any **Registration endpoint**. Members have to connect again afterward. During a sign-in, the proxy's log should show the token request arriving and the authorization server answering it.